`ugc-caption-overlays` belongs to UGC Video Ads Skills - Automations.app, a Claude marketplace plugin for user-generated content (UGC) video ads. The listing says that this skill writes caption and text-overlay plans for such ads. Four things are named as part of those plans: readable subtitles, accessibility, disclosure visibility and synchronized proof.